**Q: Same token, same script: flagged message reads succeed from our office server and return 403 from my laptop at home. We're on Claude Platform. What differs?**

The address that the request comes from is a likely difference. If your organization has an IP allowlist, a Safety Cases API request to read a flagged message must be sent from an address on that list. Find out whether your organization has one, and if so, run the script from a listed address.

Should the 403 persist from an allowed address, go through the other Claude Platform checks. The access token for flagged messages needs the `flagged_messages:read` scope, and its user or service account needs the admin role. Also unset `ANTHROPIC_API_KEY` and `ANTHROPIC_AUTH_TOKEN` on the laptop if they hold other credentials.